**Could someone show me what the request object looks like for a simple streaming call to Claude from Java? I just want a tiny test prompt running.**

In the Claude Java SDK, you build a `MessageCreateParams` with a model, a token limit and a user message, then pass it to `client.messages().createStreaming(params)`. This example asks `claude-opus-5-6` for a haiku:

```java
MessageCreateParams params = MessageCreateParams.builder()
    .model("claude-opus-5-6")
    .maxTokens(64000L)
    .addUserMessage("Write a haiku")
    .build();

try (StreamResponse<RawMessageStreamEvent> streamResponse = client.messages().createStreaming(params)) {
    streamResponse.stream()
        .flatMap(event -> event.contentBlockDelta().stream())
        .flatMap(deltaEvent -> deltaEvent.delta().text().stream())
        .forEach(textDelta -> System.out.print(textDelta.text()));
}
```

The model is given as a string, `maxTokens` receives the long literal `64000L`, and `addUserMessage` supplies the prompt. This builder chain has no streaming setting: the call to `createStreaming` is what returns the reply as a stream of events.